Ben, an IT manager, emails the whole company before maintenance on the servers that run Claude's coding sessions. Half the engineers miss the email and are surprised when their work is interrupted.

His company uses a Claude Code self-hosted environment, a public beta on Team and Enterprise plans in which cloud sessions run on runners inside its own network. A status message on the environment puts the notice where engineers are working. Before a restart that will interrupt sessions, someone with the Owner role posts the message from the **Cloud environments** admin page at claude.ai/admin-settings/cloud-environments. Members then see it at claude.ai/code in their sessions in that environment.

If Ben isn't an Owner, he asks one to post it. The Owner should set an expiry with the post, or remove the message once the runners are back.